**Briefing: package-feed tokens under srt's Windows profile read grant**

The profile read grant in the Anthropic Sandbox Runtime's Windows alpha opens listed parts of the user profile to sandboxed commands. Several configuration files are readable on purpose, so that signing in to a private package feed works inside the sandbox. The consequence is that a sandboxed command can read any token stored in them.

- npm: `%USERPROFILE%\.npmrc`
- pip: `%APPDATA%\pip\pip.ini`, `%USERPROFILE%\pip\pip.ini`, `%USERPROFILE%\.config\pip\pip.conf`
- NuGet: `%APPDATA%\NuGet\NuGet.Config`
- Maven: `%USERPROFILE%\.m2\settings.xml`
- Gradle: `%USERPROFILE%\.gradle\gradle.properties`
- git: `%USERPROFILE%\.gitconfig`, `%USERPROFILE%\.config\git\config`

Maven's encryption offers no barrier here. Its master password files, `settings-security.xml` and `settings-security4.xml` in `.m2`, are readable by design, so a sandboxed command can decrypt the passwords kept in `settings.xml`.

Cargo depends on where the token was written. The files `credentials` and `credentials.toml` carry a deny on the files themselves and stay unreadable, so any operation needing a registry token fails in the sandbox. Its `config.toml` remains readable, and a registry token placed there instead of in `credentials.toml` is exposed to sandboxed commands.

The exposure reaches beyond one session. The grant is tied neither to a session nor to a user: until it is removed, every sandboxed session on the machine can read the granted directories, whatever that session's configuration says.

Two remedies exist, with different reach. Listing a file in `credentials.files` or `filesystem.denyRead` keeps it unreadable in your own sessions. Excluding it from the grant keeps it unreadable in every session.